# Two entry points, three platforms: where Managed Agents meets adaptive thinking

Claude Platform exposes adaptive thinking, in which Claude judges for each request whether reasoning is worthwhile and how much, through two interfaces. They differ in how much control the caller has over the switch.

In Managed Agents there is no switch: adaptive thinking is always on. The Messages API has it on by default as well, with two qualifications. Where it is off by default, the request enables it with `thinking: {"type": "adaptive"}`. In the other direction, `thinking: {"type": "disabled"}` turns it off, but only on a model that accepts that value.

Three platforms list adaptive thinking for Managed Agents: the Claude API, Claude Platform on AWS, and Claude Models on Google Cloud (Anthropic managed). Within any one of them, the models listed for Managed Agents are the same as those listed for the Messages API.

The Claude API has the longest roster, 18 models in both interfaces:

- Claude Fable 5.2, 5.1 and 5
- Claude Mythos 5.2, 5.1, 5 and Claude Mythos Preview
- Claude Opus 5.6, 5.5, 5, 4.8, 4.7 and 4.6
- Claude Sonnet 5.6, 5.5, 5 and 4.6
- Claude Haiku 5.5

Set the Mythos line aside and 14 models remain: the three Fable, six Opus, four Sonnet and one Haiku versions above. All 14 support adaptive thinking on Claude Platform on AWS and on Claude Models on Google Cloud (Anthropic managed). Amazon Bedrock (bedrock-runtime) carries the same 14, though its listing covers the Messages API alone. A team running Claude Sonnet 4.6 on bedrock-runtime gets adaptive thinking through the Messages API, and would look to one of the three platforms named earlier for Managed Agents.